The Admin API's Claude Academy enrollments list response, available to Claude Enterprise organizations, has a `data` array and a `next_page` field. An empty `data` means no enrollments count toward the organization. Each item looks like this:

```json
{
  "type": "academy_enrollment",
  "id": "acen_01HXYZABCDEFGH",
  "actor": {
    "type": "user_actor",
    "user_id": "user_01J3K4L5M6N7P8",
    "email_address": "sam@example.com"
  },
  "course_id": "acco_tk9do23ky8ac",
  "course_title": "Claude Code 101",
  "status": {
    "type": "completed",
    "completed_at": "2026-10-08T18:04:00Z"
  },
  "created_at": "2026-10-03T16:20:00Z",
  "updated_at": "2026-10-08T18:04:10.250000Z",
  "badge_issued_at": "2026-10-08T18:04:10Z"
}
```

The `type` is `academy_enrollment`, and the item describes one member's record in one course.